**Join request activity types in the Compliance API**

`org_join_request_created`, `org_join_request_dismissed`, `org_join_request_instant_approved` and `org_join_requests_bulk_dismissed` are activity types returned by `GET /v1/compliance/activities`, the activity feed of Anthropic's Compliance API. The first records that a user requested to join an organization. The second records that an admin dismissed a join request, and the third that a request was instantly approved. The last one, spelled with the plural "requests", records that an admin bulk-dismissed join requests. The `activity_types[]` query parameter filters the feed by type:

```
GET /v1/compliance/activities?activity_types[]=org_join_request_created
```